Mateo writes a tool server and has a description of about 3,000 characters that explains when each tool should be used. He wants to know how much of that text reaches Claude before it is cut.

Two Claude Code releases bear on the answer. Version 2.1.296 changed the default limit from 2,048 to 4,096 characters, both for MCP tool descriptions sent up front and for MCP server instructions. Mateo's text would have exceeded the old default but fits under the new one.

Version 2.1.299 then made an exception for one group of servers. Tool descriptions and server instructions from Anthropic's first-party MCP servers at `api.anthropic.com` reach Claude in full instead of being cut at 4,096 characters. That exception names only those first-party servers, so for his own server Mateo should plan around the 4,096-character default.